**Pushing only the differences from a repo to Managed Agents**

When a repository holds Managed Agents definitions and one of them changes, the Claude API should receive that change without the rest being rebuilt. Anthropic's command-line tool, `ant`, handles this by printing a plan first and then creating or updating just what differs. The resulting resource IDs land in `claude-lock.json`, a file to commit alongside the definitions. The command is `ant apply`, the recommended way to define these resources. Use version 2.18.0 of the CLI or newer, because an earlier one can refuse some agents and deployments.